**Q: I'd like to try asking Claude about charts from a Python notebook, but I've never installed anything from Anthropic. What's the minimum setup?**

Install Anthropic's Python SDK with `pip install anthropic` (in a notebook, `%pip install anthropic`), create a client, and call the Messages API. The Claude Cookbook recipe on charts, graphs and slide decks (March 3, 2024) does it with the model `claude-sonnet-5-5` and `max_tokens=8192`:

```python
from anthropic import Anthropic

client = Anthropic()
MODEL_NAME = "claude-sonnet-5-5"

def get_completion(messages):
    response = client.messages.create(model=MODEL_NAME, max_tokens=8192, messages=messages)
    return "".join(block.text for block in response.content if block.type == "text")
```

Here `messages` is the list of conversation turns that you send. For chart questions, it holds a user message with a base64-encoded PDF in a `document` block followed by your question in a `text` block.